When Claude Desktop on 3P sends access tokens (`bearerTokenType` set to `access_token`) and the identity provider supports RFC 8707, an administrator can state the gateway or proxy as the token's audience directly. The value is an https URL or, for AD FS, a relying-party identifier. Outside those two conditions the setting is not to be used, and Microsoft Entra ID deployments leave it empty. Any later edit forces users through sign-in once more. The setting lives in the `inferenceIdpOidc` object, available since version 2.7032.0, under the name `resource`.